Short on time, Elena from Anthropic's DevRel team wants to trim her write-up of a reusable skill. Her plan is to keep the final prompt and drop the account of her failed first attempts, which she assumes nobody needs.

The README template for claude-code-playground entries advises against that cut. Under the heading "How it was built", the item called Iterations reads:

```markdown
- **Iterations:** what you tried, what did not work, and what you changed. This is the most useful part; do not skip it.
```

The template ranks this item as the most useful part, and it sits beside three others: the model, the prompts and the transcript. The repository presents its demos as the result plus the story of how it was made, rather than a template to fork. Elena writes down each attempt, what failed and the change she made.